**Q: Claude Code never offers my Pro account as a login choice. I've relaunched it a few times and nothing changes. What am I missing?**

When the option to authenticate with your preferred Pro, Max, or Ultra account doesn't appear, update Claude Code with these four steps, in order:

1. Inside Claude Code, log out of the active session completely with `/logout`.
2. Run `claude update`.
3. Restart your terminal completely so that the change takes effect.
4. Run `claude` and select the correct account.

Relaunching Claude Code on its own skips the logout, the update, and the full terminal restart, all of which are part of the fix.